**Q: Am I right that once the reconciliation is done in the small-business plugin's close-month skill, the forecast and report steps aren't supposed to change my revenue figure?**

Yes. In the close-month skill from Anthropic's small-business plugin, Step 1, which runs `month-end-prep` to close and reconcile the books, owns the numbers. Nothing later in the chain recategorizes a transaction or restates revenue. The forecast step (`cash-flow-snapshot`) and the publishing step (`report-builder`) only cite the closed books. The skill repeats the rule in its list of prohibitions: "Do not restate a number downstream. Step 1 owns the books; later steps cite them." If Step 1 closes April at USD 84,200, that is the figure the final packet is meant to carry.